A recipe app turns pasted blog posts into structured ingredient lists. Its trick is to make Claude call one specific extraction tool every time, so the output arrives in a fixed shape. After an upgrade to Claude Opus 5.5, each of those requests comes back as a 400 error.

The failing setting is `tool_choice`. On Claude Opus 5.5 (`claude-opus-5-5`), the types `any` and `tool`, which force tool use, return a 400 error. Moving to Claude Fable 5.1 would not avoid the problem, since that model rejects the same two types.

The replacement has two parts. First, change the `tool_choice` type to `auto`, which Claude Opus 5.5 accepts. Second, use strict tool use for the extraction tool. Strict tool use guarantees that tool inputs conform to the schema, so when the model calls the tool, the ingredient list matches the shape that the app expects.